Vendor-check, a skill in Anthropic's Legal Productivity Plugin, tells Claude to note the gap when key systems are not connected via MCP (Model Context Protocol). Without a contract lifecycle management (CLM) system, Claude is to suggest checking the CLM manually. Without email, it is to suggest searching for "[vendor name] agreement" or "[vendor name] NDA" (non-disclosure agreement). The report must always state which systems were and were not checked. If no agreements are found, Claude is to say so clearly and ask whether they are stored elsewhere.